A mobile banking team's pull-request bot has file-editing tools, yet it keeps answering with tidy advice and leaves the code untouched. The template it sends to Claude Opus 5.6 reads:

```text
Can you suggest some changes to improve this function?
```

Claude's latest models, Claude Opus 5.6 among them, are trained for precise instruction following. Asked to suggest changes, the model will sometimes provide suggestions rather than implement them, even when edits were the intent. Explicit direction gets the action, so the team rewrites the template as a command:

```text
Change this function to improve its performance.
```

When a reviewer has already listed fixes for the sign-in code, the bot sends this instead:

```text
Make these edits to the authentication flow.
```

The tools defined in the Claude API request stay the same; only the wording changes.